**When the test conversation has nothing to fail**

A tester rewrites the system prompt of a saved conversation and sends it to Claude Haiku 5.5, hoping to see how a failed prefix check (changed content before a thinking block) is handled. The beta header `thinking-binding-controls-2026-08-01` is present and `prefix_mismatch_behavior` is unset. The Claude API returns 200 and reports no blocks. This isn't the no-error case; the test has shown nothing, and the thing to verify is whether a Claude Haiku 5.5 thinking block is in the history. The sign of this outcome is an empty `input_transformations` array.